An events coordinator keeps running her team's task-creating slash command with a blank title or a date typed as "next Friday". Tomás, who maintains the Claude Code plugin, wants those mistakes caught before anything reaches Asana.

The tool-usage guide in the mcp-integration skill of Anthropic's plugin-dev toolkit recommends validating parameters in the command before it calls an MCP (Model Context Protocol) tool. The check decides between two paths. If validation fails, the command asks the user for the missing data. If it passes, the command calls the tool and handles any tool errors gracefully. Tomás can write the guide's steps into his command:

```markdown
Steps:
1. Check required parameters:
   - Title is not empty
   - Workspace ID is provided
   - Due date is valid format (YYYY-MM-DD)
2. If validation fails, ask user to provide missing data
3. If validation passes, call MCP tool
4. Handle tool errors gracefully
```